**Does Claude get every Atlassian tool up front once the Rovo MCP Server is connected? I assumed Bitbucket tools would be sitting there alongside Jira.**

No, the tools come in two groups. With Atlassian's Rovo MCP Server, the Atlassian connector in the Claude marketplace, Claude directly sees a core set of tools for Jira, Confluence, Loom, Rovo Search and Teamwork Graph. Bitbucket is in the second group: Claude can discover additional tools for Bitbucket, Goals, Projects, Teams, Focus and Talent on demand. Bitbucket is therefore supported by the connector, but its tools are found on demand instead of appearing in the core set the way Jira's tools do.